**How to save a prospect list to Common Room**

The prospect skill in the partner-built Common Room plugin sets one rule ahead of every write: "Nothing is saved or segmented without the seller's approval." When the seller asks to save a list, Claude is told to show what will be written, meaning the records, the fields and the segment. The sequence has five steps.

1. **Dedupe.** Check each net-new company by domain with `commonroom_list_objects`, and mark it as new or already in Common Room. Existing ones are shown with their owner and segments.
2. **Check fit.** State whether each new result meets the seller's criteria and the ICP, name the fields that decided it, and recommend save or skip. The ICP belongs to the "company context", the skill's term for what the user's company sells and who it sells to. That context starts from `Me.company`, which gives the name, domains and a summary. If it is empty, Claude looks the company up as an Organization, then searches the web, and if neither helps asks the user once per session. It is loaded only for steps involving fit, ICP or positioning, not for plain lookups.
3. **Save.** Create approved companies and contacts with `commonroom_create_object`. Passing `prospectorCompanyId` or `prospectorContactId` makes name, domain, title and firmographics fill in.
4. **Segment.** Ask whether to use an existing segment or create one. If the criteria map to Common Room filters, offer a segment built from them with `commonroom_create_segment`, which stays current as companies start or stop matching. Otherwise create a segment with no filter and add the saved records with `commonroom_update_object`, up to 100 per call.
5. **Report.** List what was saved, already existed, added to segment, skipped or failed.